Rosa maintains a Go billing service and notices that Claude Code finds functions by searching text, and that mistakes in its edits surface only when she runs the build. She wants it to have what her editor has.

A Claude Code code intelligence plugin fits. It connects Claude Code to a language server, a program that analyzes one language, through the Language Server Protocol (LSP). While that server runs, Claude has two new abilities: diagnostics after its edits, and code navigation by symbol.

For Go, Rosa first installs the `gopls` binary with `go install` and confirms it is on her `PATH`. Then she runs this at the Claude Code prompt and selects **Install for you (user scope)**:

```
/plugin install gopls-lsp@claude-plugins-official
```

This works in terminal sessions. Cloud sessions don't start plugin language servers, so neither ability is available there.